**Q: What happens when Claude Tag hits a spend limit? Will it quietly stop halfway and leave me with partial work I think is complete?**

It won't. In Claude Tag, the Slack integration in beta on Team and Enterprise plans, work that would go over a spend limit is declined. It is never silently cut short.

If you're the one blocked, you can request more from your admin without leaving Slack. The alert also states the cause, telling you whether the limit or the available balance produced the block. The limits in question are the organization-wide cap and the per-channel limits, which a Primary Owner or Owner controls in the admin console's usage settings.